**Q: I assumed MagicSchool was a small pilot running in a few hundred schools. Is that about right?**

No, it was far larger than that when Anthropic published its customer case study. MagicSchool, the K-12 AI copilot that runs on Claude, supported 7 million educators who were actively using the platform, across 13,000+ schools and districts. The case study also counted over 100 million AI-powered engagements and said that millions of students had been reached through teacher-guided AI interactions. The "small" label that Anthropic attaches to MagicSchool is in the company-size field and does not describe the number of users.